**Using a modified `OkHttpClient` with the Anthropic Java SDK**

*I want to stay on OkHttp for Claude API calls but change how the client behaves. What's the procedure?*

Start with the SDK's built-in network options, and replace the default client only after trying them. If they don't cover your need, there are three steps:

1. Replace your `anthropic-java` dependency with `anthropic-java-core`, the artifact that holds the core SDK logic.
2. Copy the `OkHttpClient` class from the `anthropic-java-client-okhttp` artifact into your own code, and customize that copy.
3. Construct `AnthropicClientImpl` or `AnthropicClientAsyncImpl` using your customized client.

This works because the client implementation classes in `anthropic-java-core` can run on any HTTP client. The class to copy in step 2 is the one that ships in the SDK's `anthropic-java-client-okhttp` artifact.